**FAQ: adaptive thinking and visible reasoning in the Anthropic C# SDK**

**What is adaptive thinking?** It is a mode in which Claude decides dynamically whether to think and how much. It is the recommended mode for Claude 4.6+ models, a group that covers Fable and Mythos 5/5.1/5.2, Opus 4.6+ and Sonnet 4.6+.

**Must the configuration be wrapped before it is assigned?** No. `ThinkingConfigParam?` converts implicitly from the concrete variant classes, so a `ThinkingConfigAdaptive` object is assigned directly to `Thinking` on `MessageCreateParams`.

**Why is the thinking text blank?** On Opus 4.7+, Sonnet 5+, Fable 5/5.1/5.2 and Mythos 5/5.1/5.2, the display setting is omitted by default, which yields empty thinking text. Setting `Display = Display.Summarized` asks for the text.

**What does a request with all of this look like?**

```csharp
using Anthropic;
using Anthropic.Models.Messages;

AnthropicClient client = new();

var response = await client.Messages.Create(new MessageCreateParams
{
    Model = "claude-opus-5-6",
    MaxTokens = 16000,
    Thinking = new ThinkingConfigAdaptive { Display = Display.Summarized },
    Messages = [new UserMessageParam { Content = "How many minutes are in 19 days?" }],
});

foreach (var block in response.Content)
{
    if (block.TryPickThinking(out ThinkingBlock? t))
    {
        Console.WriteLine($"Reasoning: {t.Thinking}");
    }
    else if (block.TryPickText(out TextBlock? text))
    {
        Console.WriteLine($"Answer: {text.Text}");
    }
}
```

**What do the `TryPick*` calls do?** Every item in `response.Content` is a `ContentBlock`, a union that wraps one kind of block. `TryPickThinking` narrows it to a `ThinkingBlock` whose text is in `Thinking`, and `TryPickText` narrows it to a `TextBlock` whose text is in `Text`.

**Which line prints first?** The reasoning does, since thinking blocks precede the `TextBlock` in `Content`.